Each Monday Joanna, a project manager, retypes her Asana tasks and Google Calendar meetings into a planner that Claude built as an artifact, an interactive page with its own shareable link. She wants it to show current information, and she plans to share it with her team.

On a paid plan, a Claude artifact can read from tools a person has connected, like Asana, Google Calendar or Slack, and make changes in them. Joanna connects her tools to her Claude account and asks Claude to use them in the planner.

Each person connects their own tools, even on a shared artifact. When a teammate opens the planner, live data comes through that teammate's connections, not Joanna's. Data that Claude copied into the artifact from her tools is different: anyone who can open the artifact can see it, so she checks it before sharing.